**Reading the result of a sandbox-to-sandbox ping**

*What output am I hoping for when I test ping between self-hosted Claude Managed Agents sandboxes on Kubernetes?*

You want `100% packet loss`. Choose two running sandbox pods in which no session has run a command, then ping the second from the first pod's `worker` container:

```bash
kubectl -n cma exec <first-pod-name> -c worker -- ping -c 2 -W 2 <second-pod-address>
```

Three outcomes are possible. `100% packet loss` shows that pings are blocked, and you're finished. An answer means that pings get past your network policies and must be blocked on each sandbox node. Any other error tells you nothing either way, so fix its cause and run the test again.